**Reports a coordinator can check claim by claim**

A lead that verifies findings needs to know where each one came from, and a short report keeps its context small. In a Claude Managed Agents (beta) research session, the worker's `system` prompt asks for both: concise findings, each claim backed by a source URL or file path, in reply to exactly the question posed. The matching `description` reads "Fast, low-cost, read-only researcher. Give it one well-scoped question; it searches, reads, and reports findings with sources." The agent defined this way is "Web researcher".